**Q: Quick math check. Advisor cap of 2048, executor consults it three times in one request. Worst case for advisor output?**

The worst case is three times 2048, or 6,144 tokens. With the Claude API's advisor tool (beta), where an executor model asks a stronger advisor model for guidance, the `max_tokens` on the `advisor_20260301` tool definition in a Messages API request is applied to each consult independently. A short first consult leaves nothing extra for the second, and a long one takes nothing away from it, since calls in the same request share no pool.

Within a single consult, the 2048 covers the advisor's total output: thinking and advice text are counted together. Thinking therefore uses part of the allowance that the written guidance would otherwise have.